Client-side validation can catch malformed Claude API requests before they are sent. Ask three questions of each request: does it name a valid model ID in `model`, does it give a positive integer for `max_tokens`, and does its `messages` array contain anything? A token limit written as a string fails the second question, and an empty array fails the third. These checks are the way to avoid the 400 Bad Request response, whose error type is `invalid_request_error`.